`claude-haiku-5-5` is the model to specify in token counting when checking how Claude Haiku 5.5 will bill a document. Token counting reports the size of a prompt in tokens, and that number determines the price tier. A result above 100,000 tokens means the long-prompt prices apply, at $0.50 USD per million input tokens and $2.50 USD per million output tokens. A result at or below 100,000 tokens means the rates are $0.10 and $0.50 USD.